**Someone told me SigV4 goes away once you leave Bedrock for Claude Platform on AWS, and that we'd be forced onto API keys. True?**

No, SigV4 signing is still supported on Claude Platform on AWS. What shifts is the signing context. The SigV4 service name and the IAM action namespace both change:

| Integration | Host | Service name and IAM action namespace |
| --- | --- | --- |
| Claude in Amazon Bedrock | `bedrock-mantle.{region}.api.aws` | `bedrock-mantle` |
| Claude on Amazon Bedrock (InvokeModel, Converse) | `bedrock-runtime.{region}.amazonaws.com` | `bedrock` |
| Claude Platform on AWS | `aws-external-anthropic.{region}.api.aws` | `aws-external-anthropic` |

Notice that the `bedrock-runtime` host signs as plain `bedrock`. After migrating, both your signer and your IAM policies must use `aws-external-anthropic`, and the policies also need two STS (AWS Security Token Service) actions on top of that namespace.